**Q: This might be a silly question, but is there any point asking the AI whether it's sure? Wouldn't it just insist it's right?**

It is worth asking. If you are unsure about an answer from Claude or another AI, ask how confident it is and whether anything might be wrong. According to Anthropic, the AI often knows it is wrong but just wanted to sound confident.

This makes the follow-up a quick way to surface a hallucination, meaning an error where the AI made something up. You could write, "How confident are you in that answer, and might any of it be wrong?" The word is "often," not always, so cross-reference critical work with trusted sources as well.